Accuracy in Claude's computer use tool, which operates a desktop through screenshots, mouse and keyboard, has two weak points on supported models such as Claude Opus 5.5 and Claude Sonnet 5. The first is vision: Claude might make mistakes or hallucinate when it outputs specific coordinates. The second is tool selection: it might choose the wrong tool or take unexpected actions to solve a problem. Niche applications, or several applications at once, can lower reliability further, so complex tasks need careful prompts.